A small studio generates dialogue for game characters through Claude Platform on AWS. Its developer opens the Claude Console, sees "Custom tier," remembers that Custom organizations have no monthly ceiling on spending, and deletes the budget alert from the studio's monitoring.

The alert should go back. On Claude Platform on AWS, and likewise on Claude Models on Google Cloud (Anthropic managed), the Console shows Custom tier for every organization, whatever its actual usage tier. The monthly spend caps still apply on both platforms: $500 USD for Start, $1,000 USD for Build and $200,000 USD for Scale. A spend cap is the most an organization can spend on the API in a calendar month.

Some details work differently on these two platforms, including how spend is counted and how to raise the cap, so the studio should follow the spend limit guidance for Claude Platform on AWS specifically.